**Q: I manage a portfolio, and a colleague told me the Yardi Matrix plugin for Claude only looks up individual properties. Is that all it does?**

Your colleague has only part of it. Property search is one capability, but the Yardi Matrix listing in the Claude marketplace claims three more that matter to someone running a portfolio. It says the plugin can benchmark portfolios against their markets, surface distressed assets and acquisition opportunities, and "generate data-rich market intelligence reports."

The listed tools include `portfolio_market_comparison`, `Portfolio_Performance_Benchmark_Comparison`, `find_distressed_assets` and `market_analysis`. Asset managers are one of the three audiences that the listing names, together with analysts and investors.